**Q: I'm handing a Claude Security Project to a colleague who will need to change its configuration and add people. Which role?**

Give your colleague the Full role. On a Project in Claude Security (the beta vulnerability scanner in Claude.ai for Claude Enterprise accounts), Full lets a member manage three things: the Project's findings, its settings, and who has access to it. People with Full can also edit the threat model and documents on the Project's Resources tab. You assign the role by clicking Share in the Project. The other two roles are narrower. Triage is for viewing findings, updating their status, and starting fixes, and View is for staying informed. Your colleague also needs a seat that includes Claude Code, as does everyone who uses Claude Security.